**Q: When exactly do the data-handling questions come up? I assumed code review, once the eval inputs sampled from our Claude app's production traffic are in a pull request.**

**A:** That is too late, because the data has already been pulled and the input file committed by then. If the inputs for an eval of a Claude application come from production traffic, two sets of questions are mandatory: retention (how long the data may be kept) and PII (personally identifiable information in the samples). Ask and answer both before you pull any data. Treating them as optional, or postponing them until the file is in the repository, is a recognized failure mode of eval-building.